**Q: A while back I ran `claude plugin disable --all` and it switched off a built-in plugin too. Does it still do that, and how do I get the plugin back?**

It no longer does that to built-in plugins that are on by default. Claude Code 2.1.353 (December 18, 2026) changed `claude plugin disable --all` to leave those plugins alone.

A plugin that an earlier run turned off needs to be enabled by hand. Run this, replacing `<name>` with the plugin's name:

```
claude plugin enable cc-plugin-<name>@builtin
```

The exemption covers only built-in plugins that are on by default. It wasn't extended to other plugins.